# On-call runbook: alerts for unattended Managed Agents deployments

This runbook covers webhook alerts for scheduled deployments in Claude Managed Agents. Webhooks are in beta under the header `managed-agents-2026-04-01`.

## Log only

- `deployment.created`: a scheduled deployment was added.
- `deployment.updated`: a property changed, for instance the schedule.
- `deployment.unpaused`: the schedule is running again.
- `deployment.deleted`: the deployment was permanently removed.

## Alert: `deployment.paused`

First ask whether a teammate requested the pause, since a requested pause and an automatic one send the same event. If nobody did, a scheduled run failed with an unrecoverable error. Look for an archived subagent or an archived environment, which are both examples of such errors. Rule out rate limits as the cause: they are recoverable, and recoverable failures leave the deployment unpaused.

## Alert: `deployment.archived`

Work through three explanations.

1. The deployment was archived directly.
2. Its agent was archived, which archives the deployment too.
3. Its agent was deleted earlier, and the next scheduled run has now come around. That is the moment when a scheduled deployment of a deleted agent gets archived.

The absence of this alert can also matter. When an agent is deleted, a deployment that has no schedule is not archived automatically, so no `deployment.archived` follows unless someone archives it.

## Alert: `vault_credential.refresh_failed`

An `mcp_oauth` credential stored in a vault could not be refreshed. There are two causes to consider: the refresh token is invalid, or the OAuth server answered with an error that cannot be recovered from. Fetch the credential with a `GET` call to see which one is affected.